At a ski resort, any new binary on the lift-ticket servers needs sign-off from two engineers. A folder from an unknown blog that promises to make Claude write better snow reports is about to skip that process, on the grounds that it looks like documentation.

That folder is an Agent Skill: a directory with a `SKILL.md` file plus any referenced markdown, scripts and resources. Installing one deserves the same rigor as installing software on a production system. A malicious Skill can direct Claude to run arbitrary code, access sensitive files, or transmit data externally.

A Skill from an untrusted source must never be deployed without a full audit. For the resort, that means rating it against the enterprise risk indicators and completing the review checklist, from reading all directory content to confirming there are no data exfiltration patterns.